**Every `query()` call forgets the previous one. How do I pick up where I left off?**

*First week with the Python Agent SDK, so sorry if this is basic.*

`query()` starts a new conversation on each call unless you tell it otherwise, and `ClaudeAgentOptions` has two fields for doing so. Setting `continue_conversation=True` (default `False`) continues the most recent conversation. Setting `resume` (default `None`) to a session ID resumes that particular session.

```python
from claude_agent_sdk import ClaudeAgentOptions


def build_options(saved_session_id=None):
    if saved_session_id:
        return ClaudeAgentOptions(resume=saved_session_id)
    return ClaudeAgentOptions(continue_conversation=True)
```

Choose `continue_conversation` when the latest conversation is the one you want, and `resume` when you have the ID of a specific one.